Environments in self-hosted Claude Managed Agents are not a trust boundary. Within one deployment, the server API key reaches all of them, and any caller who has a role can start sessions in any of them. Those sessions get whatever network and files the environment's workers can reach, where workers are the programs that run the agent's shell and file tools. A deployment as a whole is meant for a single tenant and a single trust level.